`auto_paging_each` is the auto-paginating iterator that the Anthropic Ruby SDK provides on each list response. List methods in the Claude API are paginated, meaning that results arrive one page at a time. The iterator yields each item and fetches more pages as needed. A single item on the current page is read through `data`.

```ruby
anthropic = Anthropic::Client.new
page = anthropic.messages.batches.list(limit: 20)

batch = page.data[0] # one item from this page
puts(batch.id)

page.auto_paging_each { |batch| puts(batch.id) }
```